# Review comments on a Team plan's draft guide to Claude Duet for Mac

**Draft: "The Mobile app restriction setting controls who gets the Mac app."**
That setting doesn't apply to Claude Duet for Mac. The app follows the organization's Claude Duet setting.

**Draft: "Computer use has a separate organization switch for Claude Duet."**
Computer use (beta), in which Claude sees, clicks, and types in allowed apps, follows the Computer use setting for Claude Desktop. It is off by default, and an Owner or Primary Owner enables it in Organization settings > Capabilities > Claude Desktop > Computer use. An organization that has it on for Claude Desktop has it on for Claude Duet as well.

**Draft: "Once it's enabled, everyone is using it."**
Each member chooses for themselves, and anyone with a custom role needs the Computer use permission too.

**Draft: "Folders work whatever the admin settings are."**
On Team and Enterprise plans, the computer use setting covers folders. Folders are also unavailable if Claude Desktop's folders are limited in Organization settings.

**Draft: "Add any folder, including your code."**
Source code folders and system folders can't be added. The home folder can, without its Library and hidden files.

**Draft: "The trusted-devices limit can be switched off later."**
When someone first uses their Mac from their phone, Claude asks to limit the chat to their trusted devices, and that can't be undone. Continued use of the chat requires verifying each device every 18 hours by face, fingerprint, passkey, or a new sign-in. Add that some features, such as routines, work differently there.